Tomasz is scripting a cleanup for a warehouse-scheduling agent on Amazon Bedrock. His notes list three IDs, starting with `mem_`, `memstore_`, and `memver_`, and he is unsure which ones belong in the URL that blanks out an old history entry.

He is calling Redact a Memory Version, a beta endpoint of the Claude API on Amazon Bedrock. It takes exactly two path parameters, both strings. The first, `memory_store_id`, identifies the memory store holding the version and looks like `memstore_...`. The second, `memory_version_id`, identifies the version to redact (one entry in a memory's history) and looks like `memver_...`. The `mem_...` value is the memory's own ID and has no place in this path.

```
POST /anthropic/v1/memory_stores/memstore_01Wf3kQ8tZxB2mVr7HcJ4aNd/memory_versions/memver_011CZkZBJq5dWxk9fVLNcPht/redact
```

The prefixes let Tomasz match each ID to its slot: the store comes first, the version second.